An Enterprise team may want Anthropic's whole model family, Claude Mythos included, behind the security scanning of its code, yet have no Cyber Verification Program access. That access is not a requirement for Claude Security. This beta feature of Claude.ai, open to Claude Enterprise accounts, draws on the full family of models to watch codebases for vulnerabilities and to propose patches for people to review.